Two boolean flags, `allow_package_managers` and `allow_mcp_servers`, belong to `limited` (deny-by-default) networking in a Claude Managed Agents environment. Each is `false` unless set. The first permits package registries such as PyPI and npm. The second permits the MCP server endpoints configured on the agent, with no need to list them in `allowed_hosts`. Their effect stops there: the `web_search` and `web_fetch` tools gain no host from either flag, and under this policy those tools depend on `allowed_hosts`.